`credentials.create`, reached through `client.beta.organization.claude_tag.bundles` in the Anthropic Python SDK, stores a new credential in a Claude Tag Bundle and returns it. The Bundle ID comes first without a keyword, followed by `display_name`, `allowed_hosts` and `auth`. Here `Path` from `pathlib` reads a Google service account's key file, and the last line prints the new credential's ID. The Claude Tag API is in beta for Claude Enterprise organizations only.

```python
from pathlib import Path
import anthropic

client = anthropic.Anthropic()

credential = client.beta.organization.claude_tag.bundles.credentials.create(
    "capp_011CZkZjLP1cWxj5EtMmdgbq",
    display_name="Cloud Storage reports",
    allowed_hosts=["storage.googleapis.com"],
    auth={
        "type": "gcp_service_account_key",
        "key": Path("service-account-key.json").read_text(),
        "scope": "https://www.googleapis.com/auth/devstorage.read_only",
    },
)

print(credential.id)
```